The plugin field `latest_version_id` is worth saving just before each Create a version call in the Claude Platform Plugins API. The saved value marks where the plugin's versions stood before your upload. If the call then fails with a `5xx` or its response is lost, the versions newer than the saved one are the ones to examine for your upload. Record it ahead of the call, since it serves as a baseline only when it predates the upload.